A freelance developer named Tomasz wants to start several agents on a client project but has not written down who does what. He wonders whether he must prepare a file first.

With the launch command of the multi-agent-swarm plugin, as presented in the command-development skill of Anthropic's plugin-dev plugin, he does not. The Claude Code command has an interactive mode that applies only when the user has not provided a task list file, and its purpose is to help create one. In that mode the command tells Claude to use AskUserQuestion, the tool for asking multiple-choice questions, for three setup questions in this order:

1. Agent count: "How many agents should we launch?"
2. Task definition approach: "How would you like to define tasks?"
3. Coordination mode: "How should agents coordinate?"

Had Tomasz supplied a task list file, this interactive mode would not apply.